**Q: Prompt-writing techniques in Claude Academy's Amazon Bedrock course: which ones?**

The Claude Academy course "Claude with Amazon Bedrock" has a module named "Prompt engineering". It begins with a lesson that shares the module's title and then gives one lesson to each of four techniques:

- Being clear and direct
- Being specific
- Structure with XML tags, about organizing a prompt with XML tags
- Providing examples

A quiz on prompt engineering closes the module. In the outline it is placed after "Prompt evaluations" and before "Tool use".